To put a new text document into an existing memory store on the Claude API, an application needs the store's ID, a value that begins with `memstore_`. That ID goes into the URL as the `memory_store_id` path parameter, and the request is sent with the POST method to `/v1/memory_stores/{memory_store_id}/memories`. This beta operation is called Create a Memory, and the store named in the URL is the one that receives the memory.